`getUser`, a function in `src/bot.ts`, is the security boundary of the Chat SDK × Claude Managed Agents quickstart. Slack and WhatsApp sign every webhook, but a request from a browser proves nothing, so identity has to come from this function for every route that exposes a conversation. The web adapter calls it on each `/api/chat` POST. `src/app.ts` applies the same check, through `authenticate`, ahead of `/api/activity`, `/api/sessions` and `/api/history`. When it returns `null`, the result is a 401 everywhere.